**Briefing: "Building AI-native across industries with NTT, Mizuho and Mercari"**

"Building AI-native across industries with NTT, Mizuho and Mercari" was a session at the Code with Claude event. It took the form of a conversation among company leaders and was scheduled for 10:00–10:30 on the Founder stage, one of the program's tracks alongside the Builder stage and the workshops.

**The comparison.** Leaders from three companies set their experiences side by side to compare what building AI native looks like in different industries. The industries under discussion were telecommunications, banking and consumer commerce, and the companies were NTT, Mizuho and Mercari.

**The speakers.** Each company had one person in the conversation:

| Speaker | Company |
|---|---|
| Carlos Donderis | Mercari |
| Takashi Ebihara | NTT Inc |
| Tatsuto Fujii | Mizuho Financial Group, Inc. |

**The topics.** The session description names three subjects, which run from a company's start with AI toward its future plans:

1. *The first serious bet.* The conversation covered where each company placed it.
2. *The move to production.* It also covered what it took to get from pilots to production.
3. *The next bets.* The bets coming next formed the remaining subject.

All three subjects were covered within one half-hour slot, so the experiences of NTT, Mizuho and Mercari appeared together in a single discussion and not in separate company talks.